**One product, many customer clouds**

Lena's company sells an agent that operates warehouse label-printing software through the screen. Each customer hosts it through a different provider, and she must tell them who needs a patch before adopting Claude Fable 5.2. All installations declare `computer_20251124`, the earlier computer use tool.

The answer depends on the platform:

- **Amazon Bedrock:** `computer_20251124` doesn't trigger a 400 error. Claude Fable 5.2 is served there on the `bedrock-runtime` endpoint only, with an inference profile ID such as `global.anthropic.claude-fable-5-2`.
- **Claude API, Claude Platform on AWS, Google Cloud and Microsoft Foundry:** Claude Fable 5.2 rejects that tool with a 400 error, so the agent has to declare the computer use toolset, `computer_toolset_20260801`, instead.

Lena's patch therefore goes to every customer who isn't on Amazon Bedrock, including those on Claude Platform on AWS.